Case records, documentary evidence and briefs are among the documents that a user can keep in case knowledge bases, meaning collections of documents stored case by case. Analysis over those stored documents from within a Claude conversation is a function of the SuperLawyer MCP server, which Law&Company built and which appears in the Claude marketplace as the SuperLawyer plugin for Korean law.